**APIs on the same host as the token endpoint**

Running your APIs on the host that also serves your token endpoint works with Claude Tag under one condition: the endpoint sits in its own folder, as `/oauth2` does in `https://auth.example.com/oauth2/token`. Only then may an **Allowed API hosts** entry or wildcard include that host, and you go on to name the permitted paths. Entering `/graphql` opens that path and all under it; adding `*` doesn't help, as it is read as the literal character. Anything overlapping the endpoint's folder is refused. The field for these entries is **Allowed API paths**.